# Launch checklist for a Claude API agent that thinks between tool calls

Use this list when a Python SDK prototype with adaptive thinking is about to serve real traffic. It assumes a hand-written tool loop: code that calls `client.messages.create`, appends the whole response to `messages`, returns tool results, and repeats while `response.stop_reason` is `"tool_use"`.

- [ ] **The other stop reasons have a path.** A prototype often leaves the loop on anything that is not `tool_use`. Decide what the agent does for the remaining stop reasons, `max_tokens` among them.

- [ ] **A turn has a request cap.** One user question can trigger many requests in a row. Set a limit on how many a single turn may make.

- [ ] **Thinking is counted per turn.** Reset two counters when the question arrives and update them after every request:

  ```python
  output = thinking = 0  # at the start of the turn

  # after each request in the loop
  output += response.usage.output_tokens
  if details := response.usage.output_tokens_details:
      thinking += details.thinking_tokens
  ```

  Keep the guard, which reads `thinking_tokens` only when `output_tokens_details` is present.

- [ ] **The amount of thinking was chosen from data.** If the agent thinks more or less than you want, adjust effort, rerun the same questions, and compare the output and thinking totals for each turn.

- [ ] **The team has considered the tool runner.** Claude's tool runner carries out this same loop for you: sending requests, returning each response with its thinking blocks, and passing back tool results. It is the alternative to maintaining the cycle by hand.